An operations analyst is forecasting her company's AI usage and has assumed that every piece of agent work begins with an employee typing a request. She wonders whether that assumption holds at a company further along.

Ramp is a counterexample. According to the Ramp Q&A in Office Hours with Boris Cherny, Anthropic's interview series with technical leaders, more agent sessions at Ramp are now kicked off by automations than by humans. Ramp CTO Rahul Sengottuvelu said in the interview that the company has implemented agents at pretty much every part of its business, especially the engineering lifecycle. He listed coming up with ideas, figuring out where bugs are, getting notified of problems in logs and systems, writing code, reviewing it, and sometimes checking how it does in production.